A site written in code or produced by another AI tool still has to be published somewhere. One entry in the Claude marketplace says it handles this: the user brings the existing site and publishes it with hosting and a domain of their own. The same entry says that a professional website can also be created from a prompt. Both claims come from the listing for the Wix connector.